**Decision Guide: Fixing Connection Errors in the Asana Plugin for Claude Code**

The Asana plugin connects Claude Code to Asana's V2 MCP server using an OAuth app that the user registers with Asana. A healthy setup behaves this way: after the `asana` server has been added, its next use makes Claude Code open the browser for Asana consent, and once consent is approved, the `/mcp` command lists `asana` as connected. If an error appears, its name points to the fix.

**The error is `invalid_redirect_uri`.** The redirect URL in the Asana app must be exactly `http://localhost:8080/callback`, and the `--callback-port` option must be `8080`. Anyone who picks another port has to register `http://localhost:<PORT>/callback` so that the two match.

**The error is `invalid_client`.** Double-check the Client ID and enter the Client Secret again. Re-entering the secret means removing the server and adding it back from the terminal, with the app's Client ID in place of `YOUR_CLIENT_ID`:

```bash
claude mcp remove asana
claude mcp add --transport http \
  --client-id YOUR_CLIENT_ID --client-secret \
  --callback-port 8080 \
  asana https://mcp.asana.com/v2/mcp
```

**The error mentions the auth server or DCR.** DCR stands for Dynamic Client Registration, which Asana's V2 server does not support. Zero-config connection is therefore unavailable, and each user needs their own Asana OAuth app. Supply its pre-registered `--client-id` and `--client-secret`, as in the add command shown above.